Mei, an events coordinator, sent Claude a request to set up eight new caterers and florists. She expected files to start appearing, but Claude replied with questions about how she wanted the batch handled. She wondered whether her prompt had failed.

Nothing went wrong. In Cowork, a workspace in Claude, this is expected after the initial prompt: Claude may ask questions about how to handle the task, then build a plan. The plan appears in the sidebar, where Mei can review it. The purpose of settling these details at the start is to help Claude run the job end-to-end with fewer interruptions later. Mei answers the questions, reads through the plan in the sidebar to confirm that it matches what she wants, and lets Claude continue with the vendors.